Minutes from a three-day city council budget hearing come back from the archive as a 5 MiB transcript, and a newsroom's agent summarizes the opening sessions while never mentioning the final vote. No error appeared. The agent runs on self-hosted Claude Managed Agents and fetches transcripts through a Model Context Protocol (MCP) server, which offers agents tools for outside systems.

What gets stored and what the model reads can differ. The self-hosted server keeps up to 8 MiB of an MCP tool result, so a 5 MiB transcript fits. Long results are shortened, however, and the model might read only part of the stored content. A successful call therefore doesn't prove that the model saw every page.

The developer has the archive tool return one session per call. A response above 8 MiB fails differently: the server refuses it, and the model reads an error.